A ski resort's trail-and-lift chatbot on the Claude API begins each request with a long resort guide, and a developer has placed the current time on the guide's first line. She wants a quick way to tell whether that repeated text is really being reused from one call to the next.

Prompt caching is the feature that reuses a repeated prefix, and its quick health check has three parts:

1. Cache breakpoints are set.
2. The cached prefix contains no dynamic content.
3. `cache_read_input_tokens` is nonzero in responses.

The timestamp changes between requests, so her prefix fails the second check and the time has to come out of the cached portion. The third check shows in the response itself whether reads are happening. Because caching mostly fails through silent invalidation, she should run all three again after any model or effort decision.